Tables with complex layouts can be extracted from a PDF in Python by passing custom settings. A snap tolerance of 3, an intersection tolerance of 15 and the `"lines"` strategy in both directions are the values chosen in the REFERENCE.md of the pdf skill in anthropics/skills, which hands them to pdfplumber's `page.extract_tables`. To debug the extraction visually, it saves an image of the page at resolution 150, made by `page.to_image`, as `debug_layout.png`.

```python
tables = page.extract_tables({
    "vertical_strategy": "lines",
    "horizontal_strategy": "lines",
    "snap_tolerance": 3,
    "intersection_tolerance": 15
})

img = page.to_image(resolution=150)
img.save("debug_layout.png")
```